**Decision guide: what can you bring to the Speko plugin?**

Speko's plugin in the Claude marketplace accepts material that a user already has. This guide covers two such starting points, a recording and an agent configuration, after a note on the platform behind them.

**What kind of platform is Speko?**

Its marketplace listing calls it a voice AI platform, built around voice agents that both make and take phone calls. The listing states that a single API reaches 73 text-to-speech models, 54 speech-to-text models and 20 speech-to-speech models. Text-to-speech is the largest of the three groups and speech-to-speech is the smallest. These counts are the listing's own figures.

**You have a recording and need the words.**

With Speko connected, paste a link to the recording and ask Claude to transcribe it. You can request word timestamps, which tie each word to its position in the audio. The listing gives two sample prompts, each naming a different storage service:

- "Transcribe this Dropbox recording with word timestamps"
- "Transcribe this Drive recording and give me word timestamps."

**You have a voice agent configured somewhere else.**

Check whether the config comes from one of the four systems that the listing names: Vapi, Retell, LiveKit or Pipecat. If it does, Claude can convert it through the plugin. The output is described as a Speko draft.

**Summary of the choice**

| You have | Ask Claude to | You get |
|---|---|---|
| A link to a recording | Transcribe it with word timestamps | A timed transcript |
| A Vapi, Retell, LiveKit or Pipecat config | Convert it | A Speko draft |